**Can a connector tool be kept in chat but hidden from desktop sessions?**

Hiding a claude.ai connector tool from the Claude desktop app's sessions while claude.ai chat keeps using it isn't possible. One organization control covers both, along with Claude Code: the per-tool `blocked` setting. A related effect explains a connector that goes missing from the desktop app altogether, since the app passes over any connector on which all tools carry `blocked`.